**Q: I run a small shop and sales have gone quiet. Is there anything in Anthropic's Small Business plugin that handles the whole job of finding new customers, not just one piece of it?**

Yes, the `grow-pipeline` skill in that plugin (GitHub repository `anthropics/knowledge-work-plugins`) fills the sales funnel end to end. It reads the market and the competition for context, then builds a ranked list of named prospects with a reason attached to each. From there it writes personalized outreach in your own voice and logs every touch to the CRM, your customer record system.

The skill is meant for owners who want new business generally, with requests like "I need more leads," "fill my funnel," or "sales has gone quiet, get something moving." It is not aimed at a request for only a list or a single email.